The AWS, Bedrock and Foundry clients and `AnthropicVertex` in the Claude API TypeScript SDK v1 take only their own platform's credentials. A credential option they don't authenticate with causes an `AnthropicError`, which `AnthropicGoogleCloud` already threw. On the AWS and Bedrock clients, `apiKey: null` now clears the key, so requests are signed with AWS credentials. `AnthropicBedrock` stores its key in `client.apiKey`, where v0 used `client.authToken`.